# Troubleshooting: a resumed Claude Code run exits with code 1 and your prompt gets no answer

**Setup.** Your program runs Claude Code with `claude -p`. A `PreToolUse` hook returned `permissionDecision: "defer"`, which paused Claude at a tool call and left that call pending. You later resumed the session with `--resume`.

**Symptoms.** The run exits with code 1, and Claude never responds to the prompt you sent. Your `PreToolUse` hook logged nothing. The result carries `stop_reason: "tool_deferred_unavailable"`, and its `result` field begins with:

```text
<tool> isn't available, so its deferred call didn't run.
```

**Cause.** The resumed session doesn't have the tool that the pending call needs. One way this happens is that the tool comes from an MCP server that isn't connected. Claude Code doesn't fire `PreToolUse` in this situation, which explains the silent hook. Read `deferred_tool_use` in the result to see which tool is missing. As long as the call stays pending, prompts you send don't reach Claude, so retrying with different wording changes nothing.

**Fix, if you still want the call.** Make the tool available, for example by getting its MCP server connected, and resume again.

**Fix, if you no longer want the call.** Resume with a prompt and set the environment variable `CLAUDE_CODE_DROP_UNAVAILABLE_DEFERRED_TOOL` to `1`. Claude gets an error as the result of the call and then answers your prompt. Later resumes find no pending call.

**Older versions look different.** Before v2.1.319, Claude Code didn't hold the prompt back. It answered the prompt without the tool's result and dropped the call. If you're on one of those versions, send a new prompt once the tool is available.